# Troubleshooting: Claude Code's default model is unavailable on a cloud provider

**Symptom.** On Amazon Bedrock or Google Cloud's Agent Platform, Claude Code shows a notice at startup and the session runs on an earlier model than expected. On Microsoft Foundry, Claude Code uses an older model, or a request fails.

**Cause.** The deployment has no pinned models. Aliases such as `fable`, `opus`, `sonnet` and `haiku` therefore resolve to Claude Code's built-in default model ID for the provider. The model behind that default may not yet be enabled in the user's account. The default can also lag behind the newest Anthropic release.

**What Claude Code does, by provider.**

* Amazon Bedrock and Google Cloud's Agent Platform: a startup check runs, the user sees a notice, and the session falls back to an earlier version of the default model. If the default is an Opus model and no Opus version is available, the session moves to the default Sonnet model.
* Microsoft Foundry: Claude Code either switches to an older model or the request fails.

**Fix for one user on Bedrock or Agent Platform.** Start the session on a specific Sonnet or Opus version with `--model`, `ANTHROPIC_MODEL` or the `model` setting. On Bedrock, for example:

```bash
claude --model 'us.anthropic.claude-opus-4-8'
```

That version becomes the session's default for the matching alias. The startup check skips the built-in default that it replaces, and no fallback notice appears.

**If the notice still appears.** Check the Claude Code version. Before v2.1.211, the check ran and could show a notice even when a session model was explicitly configured.

Run `/status` in the session to see which model is in use.